**Q: How does a contact profile from the Common Room skill end? I mostly want something I can actually say to the person.**

The last section is meant for that. The contact-research skill in the Common Room plugin, published in Anthropic's `knowledge-work-plugins` repository, closes its profile template with two sections. Account Context comes first, with 1–2 sentences on the status of the contact's company. Conversation Starters follows, with 2–3 specific openers that the template describes as "signal-backed", meaning each rests on real data such as the person's own recent activity or a page they visited. Claude is told to omit sections that have no data behind them, and not to write openers when the data on a person is sparse.